**Using AWS credentials to retrieve an External Storage**

With an AWS access key ID, secret access key, session token, region and Workspace ID, you can fetch an External Storage record (the organization's own bucket for inference data) by signing the request with SigV4:

```bash
curl https://aws-external-anthropic.$AWS_REGION.api.aws/v1/organizations/external_storage/$EXTERNAL_STORAGE_ID \
    -H 'anthropic-version: 2026-10-21' \
    -H 'anthropic-beta: efs-2026-10-01' \
    --aws-sigv4 "aws:amz:$AWS_REGION:aws-external-anthropic" \
    --user "$AWS_ACCESS_KEY_ID:$AWS_SECRET_ACCESS_KEY" \
    -H "x-amz-security-token: $AWS_SESSION_TOKEN" \
    -H "anthropic-workspace-id: $ANTHROPIC_AWS_WORKSPACE_ID"
```

Set `EXTERNAL_STORAGE_ID` to the bucket ARN when `provider_config.type` is `aws`. This is how the beta Get External Storage endpoint is called on Claude Platform on AWS.